**Q: If I give a Claude Managed Agents agent my own function as a tool, my code has to run it rather than Anthropic's servers. Have I got that right?**

Yes, custom tools are client-executed. You define one as `{"type":"custom", name, description, input_schema}`, and a call goes through four steps:

1. The agent emits `agent.custom_tool_use`.
2. The session idles with `requires_action`.
3. Your client runs the tool.
4. You send `user.custom_tool_result`, including the `custom_tool_use_id`.

Tools from an MCP server are added differently, through an MCP toolset entry:

```json
{"type":"mcp_toolset","mcp_server_name":"…"}
```

The `mcp_server_name` value references an entry in the agent's `mcp_servers`, and those MCP tools are server-executed.